Steve Neola, Senior Director of Product at Scribd, praised the support Anthropic gave during Scribd, Inc.'s project to generate metadata with Claude. "The support interaction was really impressive," he said in Anthropic's case study. He described how it worked: "We had a Slack channel where we could ask questions in real time and get feedback, which enabled faster turnarounds and implementation efficiency."